Rolling out software to 900 laptops and phones is what worries the developer at a regional newspaper group. Reporters use Claude on the web and on mobile, editors use it in Microsoft 365 and Slack, and the tech desk works in the terminal. All of them should follow one rule set.

Inference hooks remove the rollout. They run on Anthropic's servers and ask the organization's AI security server for an allow or deny verdict, with nothing installed on devices. One hook governs conversations across all Claude products in a Claude Enterprise organization, including claude.ai, Cowork, Claude Code, Claude for Microsoft 365, Claude Tag and Claude in Chrome. It holds on the web, in desktop or mobile apps, in the CLI and in Slack.

File checks, which are in beta, cover less: only some uploads on claude.ai.